A partner reviewing a five-year forecast has a nagging feeling that the growth line climbs too steeply. His usual check is asking colleagues what they remember about similar businesses.

A follow-up prompt to Claude gives him a firmer test. After Claude builds a financial model, a user can ask it to research how similar companies actually grew at the same stage, drawing on portfolio companies or public comps (comparable listed companies). Claude then says whether the forecast is reasonable or too optimistic.

Claude Academy's "Build financial models" use case offers this prompt, where ARR is annual recurring revenue:

```
These growth numbers feel optimistic. Pull actual growth trajectories from similar healthcare SaaS companies—either from our portfolio or public comps. Show me year-over-year growth rates for companies that started at $50M ARR. Does our path match reality or are we being too aggressive?
```